`GET /v1/organizations/academy/enrollments` is the List Academy Enrollments endpoint of the Claude API. A request to it lists the Academy Enrollments that belong to an organization's members. Every enrollment in that list shows the progress of a single member in a single Claude Academy course.

```
GET /v1/organizations/academy/enrollments
```